The `scope` field of the local Microsoft 365 connector for Claude Desktop governs what the connector requests, and narrowing or removing it shrinks that request at the next sign-in. It does not narrow the tokens that the app registration can already obtain. Microsoft Entra issues tokens carrying every scope previously consented for the app, whatever is requested. Revoking access takes a different step: in the Microsoft Entra admin center, go to **Enterprise applications**, open the connector's app, and remove the consent under **Permissions**.